An automation engineer named Hye-jin has a wrapper script that adds the same options to every `claude` call: streamed output for her log viewer and a session ID she picks herself. She wants to reuse the wrapper to start sessions on her company's own runners.

Those options have to come off. Claude Code's `--environment` flag (v2.1.224 or later) creates a session on a self-hosted environment, a public beta feature on Team and Enterprise plans. It doesn't support `--output-format stream-json`. It also can't be combined with flags that resume, attach to, or preconfigure a session, such as `--resume`, `--continue`, `--teleport`, `--session-id`, or `--init-only`.

Hye-jin switches to plain JSON output and takes the ID that the CLI prints:

```bash
claude -p "<prompt>" --environment <environment-id> --output-format json
```

To send another message to that session, she uses a separate command, `claude -p "<message>" --cloud <session_id> --output-format json`, without `--environment`.